The Comparable Companies and Price Target Methodology passages are part of the valuation template in the earnings-analysis skill of Anthropic's earnings-reviewer agent plugin (financial-services repository). The first sets the company's NTM P/E (next-twelve-months price-to-earnings ratio) against the peer median and argues for a premium, discount or inline valuation. The second states the new and prior target as a percentage-weighted blend and adds the implied upside.

```
Our $XXX price target (prior: $XXX) is based on:
- XX% DCF
- XX% NTM P/E of XX.Xx (vs. peers at XX.Xx)
- XX% EV/EBITDA

Implied upside: +XX% from current price of $XXX
```